Priya teaches data science at a community college and wants to fix an example notebook in Anthropic's collection of Claude code recipes. Her classroom laptop has an older Python install, and she wonders whether it will do for development work.

The collection is the Claude Cookbooks, kept in the GitHub repository anthropics/claude-cookbooks. Its CONTRIBUTING.md sets two prerequisites for contributor development. The first is Python 3.11 or higher. The second is a package manager, meaning a tool that installs Python dependencies: either uv or pip. The guide marks uv as the recommended choice and accepts pip as the alternative.

If Priya's laptop runs a Python version below 3.11, she needs a newer one before setting up the project. With 3.11 or later in place, she can install uv or stay with pip.